**Using `--bare` with `--add-dir`. What loads from the added folder?**

Of its skills, commands, and agents folders, only the skills folder loads. Claude Code's bare mode normally skips auto-discovery of skills, custom commands, and subagents, but a directory you name with `--add-dir` gets special treatment:

| Folder in the added directory | In bare mode |
| - | - |
| `.claude/skills/` | Loaded |
| `.claude/commands/` | Skipped |
| `.claude/agents/` | Skipped |

One catch applies from Claude Code v2.1.286 on. Bare mode sends no system reminders, so Claude isn't given the list of available skills, and that includes the ones from an `--add-dir` folder. To bring custom agents into a bare run, pass them with `--agents <file-or-json>`.